Minutes after pushing renewed certificates, a developer on a podcast network's ad-inventory tool is ready to ask Claude a trial question and call the job finished. Some of the deployments run on Helm and some on Docker Compose, and the team supplied the server certificate.

One step sits between deploying and testing. The Claude Enterprise MCP tunnel procedure for replacing the certificate authority (CA) of a supplied server certificate has a separate step to stop serving the old certificate.

On Helm, run a rollout restart in each cluster, and wait until the rollout ends and no old pod is listed. On Docker Compose, each host must either log `TLS certificate reloaded` with a time after the new files were copied, or have had its containers created again after that copy.

Run the tool-call test only when each install serves the new certificate. The old CA stays active until the test passes.